**Can screen reader users tell the Admin Console's controls and pages apart?**

*One of our admins uses a screen reader. Before she takes over our Claude for Government setup, I'd like to know whether repeated buttons all sound identical and whether the wizards are easy to follow.*

Claude for Government release 2026.08.26.1 addressed both concerns with better screen reader support in the Admin Console. Dialog options, repeated buttons, and usage meters began to be announced with distinct names. Every page got its own browser title. The setup wizards also started moving keyboard focus to the new step's heading whenever the step changes, so she lands at the heading of each step as she moves through.